**"Give AI the context and goals it needs" in AI Fluency for Scientists (beta)**

"Give AI the context and goals it needs" is the second part of the Claude Academy course AI Fluency for Scientists (beta). It shows what an AI needs to know to be helpful and how to make that context persist between sessions, because AIs tend to give generic answers without context about your work. Learners end it with an AI that already knows their research, methods and goals, plus five experiments to try with it.